# How to add Enterprise-Managed Authorization to an MCP client

Enterprise-Managed Authorization is a Model Context Protocol (MCP) extension that lets an organization's identity provider (IdP) decide which MCP servers its employees can reach. These steps take a client from sign-in to an access token.

**1. Declare the extension.** Support is announced in the per-request capabilities, inside `params._meta`:

```json
{
  "jsonrpc": "2.0",
  "id": 1,
  "method": "...",
  "params": {
    "_meta": {
      "io.modelcontextprotocol/clientCapabilities": {
        "extensions": {
          "io.modelcontextprotocol/enterprise-managed-authorization": {}
        }
      }
    }
  }
}
```

**2. Sign users in with SSO.** Users authenticate to the client through the enterprise IdP. The login yields an Identity Assertion, which is either an OpenID ID Token or a SAML assertion. Save it for the next step.

**3. Request an ID-JAG.** An ID-JAG (Identity Assertion JWT Authorization Grant) comes from the IdP's token endpoint through a Token Exchange request, as defined in RFC 8693. Three settings identify what is wanted and for whom:

- Set `requested_token_type` to `urn:ietf:params:oauth:token-type:id-jag`.
- Put the saved assertion in `subject_token` and its type in `subject_token_type`. A SAML client may first trade the assertion for a Refresh Token and send that in its place.
- Set `audience` to the issuer identifier of the MCP Authorization Server.

The request also accepts an optional `resource` parameter that names the MCP Server.

**4. Trade the ID-JAG for an access token.** Send it to the token endpoint of the MCP Authorization Server with the `urn:ietf:params:oauth:grant-type:jwt-bearer` grant. Do not redirect the user to that server's authorization endpoint. The access token that comes back is what the client uses to call the MCP server.